Headers whose names begin with `anthropic-priority-`, for example `anthropic-priority-output-tokens-limit`, carry information just by being there. Their presence on a Claude API response means the request was eligible for Priority Tier, the legacy prioritized tier for organizations with an existing commitment, even if the request was over the limit. They come with `service_tier="auto"` requests to a model that has a commitment. The tier actually assigned is reported separately, in the `service_tier` field of the `usage` object.